# Troubleshooting: `Edit` and `Write` are blocked in a Claude Code background session

**Symptom.** A background session in Claude Code can't use the `Edit` or `Write` tool on files under its current directory in the main checkout.

**Cause.** This is the default isolation behavior. The `worktree` object in `settings.json` configures how Claude Code creates and manages git worktrees (separate working directories of one repository) for `--worktree`, the `EnterWorktree` tool, isolated subagents, and background sessions. Its sub-keys are `baseRef`, `symlinkDirectories`, `sparsePaths`, `bgIsolation`, and `location`, and the object itself is unset by default. The sub-key responsible here is `bgIsolation`, which defaults to `"worktree"`. Under that value, Claude Code holds the block until the session calls `EnterWorktree`.

**Normal resolution.** The block ends once the session calls the `EnterWorktree` tool.

**If git worktrees are impractical for the repository.** Switch isolation off, and background jobs edit the working copy directly:

```json
{
  "worktree": {
    "bgIsolation": "none"
  }
}
```

**Opposite symptom: a background session edited files in place while `bgIsolation` was `"worktree"`.** Two cases explain this.

1. You sent the session to the background yourself with `←` or `/background`. Such a session edits files in place, and the value of `bgIsolation` makes no difference.
2. The directory isn't a git repository and a `WorktreeCreate` hook failed. Outside a git repository, that failure releases the block, and the session can then edit the working directory in place.